**Q: I assume that moving a listing to another category needs its own special flow in commerce-agents, and that the agent waits until I give it the exact category name. Is that so?**

Neither assumption holds. The catalog-listings skill of the merchant agent in Anthropic's anthropics/commerce-agents repository treats a categorization fix as a listing update like any other, staged in the same turn. The destination is a category that a catalog read returned. Failing that, Claude uses the name the request implies and writes it into the note as the assumption. The preview of the staged change shows the category before and after, and that preview is where the operator corrects the name.